Switching one browser operation on or off for Claude doesn't require describing the whole toolset. In the beta browser toolset of Anthropic's Python and TypeScript SDKs, each operation is called a member, and you name just the members whose settings should differ. Those per-member entries go in the driver's `configs` option. In TypeScript, with `MyBrowser` standing for your driver class:

```typescript
const browser = new MyBrowser(backend, {
  configs: { navigate: { enabled: false } }
});
```